# True or false: five claims about Resumable Messages

Resumable Messages are a beta feature of the Messages API (header `resumption-2026-10-08`) that continues a paused assistant turn in a later request by means of a resumption token.

**"The token is all I need to resume tomorrow."** False. A later request also needs the original request, the complete blocks, and the latest `container` ID if there is one. The last token expires after 24 hours, and any incomplete text should be kept in case the turn must continue without a token.

**"Output from the first request costs nothing more once it's written."** False. Every resuming request counts the turn's earlier output as input.

**"I can show the half-finished block of the last response."** True, with one exception. A block that was cut off is missing from `content`, which may be empty, but its output is in `incomplete_content` and in the block's stream events. After a `refusal`, that output is not for display.

**"No token means the turn ended normally."** False. The last response can stop at `tool_use`, `refusal`, `model_context_window_exceeded`, `max_tokens`, `server_timeout` or `pause_turn`, and each of these `stop_reason` values has its own handling. A refused response's tool calls must never be run.

**"Claude Haiku 5.5 supports the feature on Google Cloud."** True. It is in beta there, both Anthropic managed and Google managed, as it is on the Claude API and on Microsoft Foundry (hosted on Anthropic). Those platforms also support Claude Sonnet 5, 5.5 and 5.6, Claude Opus 4.8, 5, 5.5 and 5.6, Claude Fable 5, 5.1 and 5.2, and Claude Mythos 5, 5.1 and 5.2.